Memory in the Claude app went through what Anthropic called "extensive safety testing" before its October 2025 expansion to Pro and Max plans. The tests covered sensitive wellbeing-related topics and edge cases, including whether memory could reinforce harmful patterns in conversations, lead to over-accommodation, or enable attempts to bypass Anthropic's safeguards. Anthropic reported that the testing identified areas where Claude's responses needed refinement, and that it made targeted adjustments to how memory functions.